**I'm new to this. What skills come with the itinovo CRM plugin, and what are their exact names?**

The Claude marketplace listing for itinovo CRM, the plugin for the itinovo travel-industry CRM, shows these skills among what's included:

- `confirm-with-suppliers` asks suppliers to confirm the services of sold trips.
- `follow-up-open-quotes` finds quotes still waiting for an answer.
- `import-clients` brings in a client list from a spreadsheet, a CSV or another CRM's export.
- `load-supplier-price-list` loads a supplier's price list or contract.
- `log-client-emails` records emails exchanged with a client in that client's booking.
- `offer-to-template` turns a past offer or a tour operator's programme into a reusable template.